Imagine an admin generates a key for a Claude Console organization in the morning and the Compliance API is enabled that afternoon. The morning key won't read the Activity Feed, the Compliance API's organization-wide activity events, because it predates enablement; a newly created replacement is needed. Creating either key requires the admin role in an organization, which rules out individual Console accounts. These are the conditions to check before creating a Console Admin API key.